**Skip the check option for Claude Tag gateways**

**Skip the check** is an option in the dialog for connecting a gateway on Claude Tag's **Federated agent access** page. It lets an admin connect without the connection check when "The check can't run right now. Try again later, or skip the check and record why." persists after waiting a few minutes and retrying. The admin selects **Skip the check**, fills in **Reason for skipping**, and clicks **Connect without the check**. To record a passed check afterward, remove the gateway and reconnect it later.